A graduate student remembers an annoyance from earlier in 2026: she had spent an hour with Claude in her browser gathering citations, then opened the Claude desktop app and found that it knew nothing of that work. That was how Claude in Chrome behaved before August 12, 2026. A session in its side panel was separate from sessions in the Claude apps, so neither the context nor the conversation carried between them. Anthropic changed this on August 12, 2026, when the side panel began running the same Claude Cowork session used on desktop, web, and mobile. The disconnect she ran into belongs to the earlier design, in which the browser panel and the apps kept their sessions apart.